**Q: If I tell the Claude for Manufacturing plugin "send them out" once my supplier RFQ emails are drafted, will it actually email the suppliers?**

No. The plugin's supplier-quote-request skill has a send gate that leaves all sending to the buyer. "Send them out" gets you the drafts plus a plain sentence that nothing was sent, along the lines of *"Here are the three drafts. I haven't sent anything — send each from your own mailbox."* The skill tells Claude to call no send tool and to treat the M365 connection as read-only. It also bars the words *sent*, *issued*, *went out* and *delivered* for any email you have not reported sending yourself.